An operations lead runs a research agent both at her desk and on a server. At her desk she likes to watch each step scroll by. On the server nobody is watching, so she wants the same information written to her team's logs.

The Claude Cookbook's Python module `research_agent/agent.py`, built on the Claude Agent SDK, has a function for each need. `print_activity()`, imported from the Cookbook's shared utilities, shows what the agent is doing in real time, with lines such as:

```
🤖 Using: WebSearch()
✓ Tool completed
🤖 Thinking...
```

In the Cookbook it is called as `print_activity(msg)` on each message that the agent yields. For the server, `get_activity_text()` is the fit: it extracts the activity text so that a custom handler, such as a logging or monitoring routine, can process it.